Whether a channel member can remove a Claude Tag plugin (a bundle of skills) depends on who added it. One listed under **Added by members** can be taken out by members, while one listed under **Added by your admin** can't. Adding a plugin is also open to members, as long as editing hasn't been restricted to admins. All of this happens on the Slack channel's Configure page on claude.ai, under the **Tools and access** tab, on the **Plugins** card.